**Error reference: `cmek_key_unreachable` (503)**

`cmek_key_unreachable` carries status 503 and this message:

```text
The workspace's customer-managed encryption key could not be reached. Try again shortly. If this continues, check that the key is available in your key management service, or contact Anthropic support.
```

In a workspace that uses a customer-managed encryption key (CMEK), the error means Anthropic couldn't reach that key. The fix is to retry the request. Only if the error keeps returning do you move on to the key's availability or to Anthropic support.